An operations lead built a Claude artifact that pulls figures from a connected app and shared it with her department. It looks complete on her screen, but a colleague sees an error where the figures should be.

Viewers of a shared artifact use their own access. An artifact that pulls from connected apps relies on the viewer's connections, not those of the person who shared it. If a viewer can't access a data source, that part of the artifact shows an error instead of the sharer's data. Her colleague needs his own access to that data source to see the figures.

There is one exception. A Claude Data dashboard shared with live sharing, which is in beta, shows people in the organization results from the sharer's connection.